An aquarium is moving its exhibit-sign text generator from an Azure VM into a Kubernetes cluster, and the developer wonders whether the proof of identity sent to Anthropic will look completely different afterward.

With Workload Identity Federation, where a Microsoft Entra ID token is exchanged for a Claude API access token, the two Azure paths share the key claims. On the VM the workload uses a managed identity; on Azure Kubernetes Service (AKS) it uses Entra Workload Identity. In either case the JSON Web Token presented to Anthropic names the tenant-specific Entra issuer, and its `sub` and `oid` claims both contain the managed identity's object ID. For a v2.0 managed identity token, those fields look like this:

```json
{
  "iss": "https://login.microsoftonline.com/<TENANT_ID>/v2.0",
  "sub": "9f8e7d6c-1a2b-3c4d-5e6f-...",
  "oid": "9f8e7d6c-1a2b-3c4d-5e6f-..."
}
```

What the move changes is the method by which the workload obtains that token.